Environment caching in Claude Code cloud sessions reuses a filesystem snapshot as the starting point for new sessions. The setup script, a Bash script that runs before Claude Code launches, executes the first time a session starts in an environment. Anthropic then snapshots the filesystem, and later sessions skip the script and begin with dependencies, tools, and Docker images on disk. Caching is automatic: there is no setting to enable and no snapshot to manage. Setup that runs longer than roughly five minutes isn't cached.